Moving a wholesale bakery's order assistant from PHP to Java looked like a copy-and-paste job for the Claude API error handlers. Most lines carried over, yet the ones for a rejected key and a dropped connection would not compile.

The Anthropic Java and PHP SDKs agree on six exception names: `BadRequestException` (400), `PermissionDeniedException` (403), `NotFoundException` (404), `UnprocessableEntityException` (422), `RateLimitException` (429) and `InternalServerException` (500 or higher). Two failure types have different names:

| Failure | PHP | Java |
|---|---|---|
| 401 | `AuthenticationException` | `UnauthorizedException` |
| network | `APIConnectionException` | `AnthropicIoException` |

The developer renames those two clauses and imports the Java classes from `com.anthropic.errors`, where PHP used `Anthropic\Core\Exceptions`. The final fallback clause changes as well, from PHP's `APIStatusException` to Java's `AnthropicServiceException`.